# Which file is the manifest for a Claude Code marketplace plugin

A Claude Code plugin marketplace is defined by `.claude-plugin/marketplace.json`, whose `plugins` array holds one entry per plugin. The plugin that Claude Code fetches for an entry may also carry its own manifest, `.claude-plugin/plugin.json`. Because an entry accepts manifest fields too, Claude Code needs a rule for choosing between the two descriptions.

The first question is whether `plugin.json` exists. When the fetched plugin has none, the marketplace entry serves as the manifest, and the entry's `strict` value makes no difference. Fields written on the entry, such as `mcpServers`, `lspServers`, `userConfig`, and `channels`, take effect in this case.

When the plugin does ship a `plugin.json`, that file becomes the manifest. The same four fields, `mcpServers`, `lspServers`, `userConfig`, and `channels`, should then be declared in `plugin.json` and not on the entry.

The second question arises only when `plugin.json` is present and the entry also declares component fields. There are six of these: `commands`, `agents`, `skills`, `hooks`, `outputStyles`, and `themes`. The entry's boolean `strict` field settles what happens to them.

Under `strict: true`, which is the default, `plugin.json` remains the authority and Claude Code appends the entry's component fields to it. A maintainer can therefore add skills or agents from the catalog without editing the plugin. The `hooks` field is the exception to appending: for a hook event that the entry defines, the entry's matchers replace the manifest's matchers for that event. Under `strict: false`, any component field on the entry conflicts with `plugin.json`, and the plugin does not load.